The Claude Sonnet 4.6 System Card, the Claude Sonnet 4.5 System Card and the Claude Haiku 4.5 System Card each supply detailed documentation for a single Claude model. In that order, Anthropic publishes them at https://www.anthropic.com/claude-sonnet-4-6-system-card, https://www.anthropic.com/claude-sonnet-4-5-system-card and https://www.anthropic.com/claude-haiku-4-5-system-card. All three are listed individually on the Model cards page of the Claude Platform documentation.